A backend developer at a food delivery startup sees his MCP tunnel certificate cleanup fail with a 403, but his log records only the status number. The response body can tell him more. For the Claude Admin API's beta Archive Tunnel Certificate endpoint, `POST /v1/organizations/tunnels/{tunnel_id}/certificates/{certificate_id}/archive`, a specific error code is given as the value of `error.details.error_code`.

The code listed for this endpoint is `sandbox_egress_restricted`, which comes with HTTP status 403. Like any method, the endpoint can also return the general HTTP errors, so the status alone isn't enough to identify the failure. He should log `error.details.error_code` alongside the status and check whether it equals `sandbox_egress_restricted`.

The endpoint is deprecated and will be removed after a migration window, with `/v1/tunnels` on the Claude API superseding it.